`history.md` is the event log kept for each matter in the `litigation-legal` plugin (anthropics/claude-for-legal repository). The `/matter-intake` command seeds it, and both `/matter-update` and `/matter-close` append to it afterwards. In practice the file is append-only, and its past entries are to be treated as record.

```
matters/[matter-slug]/history.md
```